Sending each request yourself and answering Claude's browser actions in your own code is a supported way to use the browser toolset, which is in beta in the Anthropic Python and TypeScript SDKs. With a driver instance called `browser` and a `tool_use` block called `call`, the pieces are as follows. Python passes `tools=[browser]` and answers with `browser.tool_result(call)`. TypeScript passes `tools: [browser.toJSON()]` and answers with `await browser.toolResult(call)`. After a failed call, the turn's later calls are answered without being run. This approach replaces the SDK's tool runner, which is optional.